**The Managed settings (remote) row of `/status` and in-app sign-in**

The **Managed settings (remote)** row of `/status` in Claude Code reports when an organization's in-app cloud sign-in is bypassed. It names the responsible variable and says `your organization's sign-in to its cloud provider is not used`. This appears when the computer's managed settings set certain cloud credential variables. Claude Code then neither uses nor offers the in-app Google, Workforce Identity, or Entra ID sign-in of the Enterprise Admin Console connection on that computer. Model requests are signed with the computer's credentials, such as the file named by `GOOGLE_APPLICATION_CREDENTIALS`.